Someone who holds an Airwallex account and wants to direct actions across it from Claude, using ordinary written requests, can look to a plugin described for that purpose in the Claude plugin marketplace. The marketplace entry claims to carry the global financial infrastructure of Airwallex into Claude, with plain language as the means of coordinating work across the account. The plugin is named Airwallex AgentOS.